**`--max-requests` and `--max-conversations` as spending limits**

`--max-requests` and `--max-conversations` bound the size of a first run of `drop_block_probe.py`, the Python script that replays captures to test preserved thinking (the Claude API check that thinking blocks match their conversation, on models such as Claude Mythos 5.2). The limits matter because each request the script replays to `/v1/messages` is billed. Work out the expected cost as the request count multiplied by input size at current rates, fetching those rates fresh instead of relying on remembered prices.